Empty output from the fingerprint command, on an install that has connected to a Claude Enterprise MCP tunnel at some point, is a signal to consult your records during a tunnel check. The engineer looks up the old certificate authority (CA) fingerprint and includes it among the expected CAs. A second result calls for the same action: the install prints a fingerprint, but the Owner can't match it to anything on the tunnel's page under **Certificates**.